Ingrid, a front-end developer for a recipe-writing app, has three tickets open. Suggestions should appear as editors type, a window should list drafts to choose from, and background material should be attached to a message before it goes to Claude. She expects three separate designs.

All three are common uses of resources, the app-controlled primitive in an MCP (Model Context Protocol) server. Resources can populate autocomplete options in a UI, supply documents to display in a file picker, and add context to messages before they are sent to Claude. In each case her application code decides when to fetch the data and what to do with it, so Ingrid can build her suggestions, her draft list and her attached background on resources.